Kubernetes operators can solve both database causes of missing risk detection on a self-hosted Claude Managed Agents server by applying the change. For an unapplied migration, that step is enough, since it runs the migration. For missing privileges, signaled by `lacks privileges` or `could not be checked` at startup, edit the values file first: put the name of the servers' database role in `migrate.grantTo`.